When a Horoshop (Хорошоп) seller writes "check payments" or "звір оплати" and provides a bank statement or their own list of payments, those records can be matched against unpaid orders, and confirmed orders are marked as paid once the seller approves. The skill that does this is check-payments, listed as part of the Claude marketplace plugin Store Manager for Horoshop by MakeBox.